Access to Enterprise Frontier Safeguards (EFS), in beta on Claude Platform on AWS, allows workspaces that are configured to retain data to keep copies of your API requests and responses. The storage location makes no difference: this applies to Anthropic-managed storage and to your own bucket. Copies that have already been kept stay in place when you reconfigure workspace or organization settings afterward.